An astronomer connects an older Linux server to Claude Science over SSH and asks for a light-curve fit. The Claude desktop app then asks whether it may run code there without a sandbox, and he isn't sure why.

The sandbox limits which files and sites code can reach. If Claude Science's sandbox can't start on a machine connected over SSH, Claude can run analysis code without it. With desktop app version 19.28495 or later, he selects **Allow** when the app asks to run code there without a sandbox.

Not every chat shows this prompt. The app asks only in chats that he writes in the desktop app. It doesn't ask in the new version of projects, or in most chats on Team and Enterprise plans. Before allowing it, he should remember that over SSH Claude acts as him and can change and delete files on the server.